**Q: All the tasks that use both merged agents passed. So I only need to read traces for failures, correct?**

No. After a merge of two subagents, Anthropic's single-agent-loop-kit (step 2) says to open the trace of every task that runs both agents of the pair, even if it passed. These are the chain tasks, where the first half of the work feeds the second. In each trace, check that what the first half found, such as an id or a date, was actually used by the second half. The kit's reason is that "A merge that passes by luck shows up here." A passing grade alone does not show that the value was carried through.